**The `data` array in Get Cost Over Time**

`data` holds the time buckets returned by `GET /v1/organizations/analytics/cost_report`, the Claude API's legacy cost report for Claude Enterprise plans (key scope `read:analytics`). Every entry covers one `bucket_width` interval and has three fields: `starting_at`, the inclusive start; `ending_at`, the exclusive end; and `results`, the array of cost rows. An interval without data still appears, with an empty `results` list:

```json
{
  "ending_at": "2026-09-02T00:00:00Z",
  "results": [],
  "starting_at": "2026-09-01T00:00:00Z"
}
```

For new integrations, Anthropic points to `GET /v1/organizations/analytics/cost`.